A system prompt breakpoint (`cache_control` on the end of the system prompt) limits the cache damage from threshold compaction, the Claude Messages API beta `compact-2026-01-12` that summarizes older context at a token trigger. Every compaction yields a new summary that has to be written to the prompt cache. With no extra breakpoint, the cached system prompt is invalidated too and gets re-cached alongside the summary. With the breakpoint, the system prompt is read from cache through multiple compactions, and the summary is the only new entry.